**Question: So my endpoint got `session.status_idled` for a Managed Agents session. I want to message the person who owns it, but all I see are IDs. What now?**

Load the session with the ID you were given. Managed Agents webhook payloads carry only the event type and resource IDs, and for this event the one you need is `data.session_id`. In the Python SDK, pass it to the beta method `client.beta.sessions.retrieve()` to get the session's current state:

```python
data = event.data  # event returned by client.beta.webhooks.unwrap(...)
match data.type:
    case "session.status_idled":
        session = client.beta.sessions.retrieve(data.session_id)
        notify_user(session)
```

`notify_user` stands for your own messaging code. Read `data.session_id` and not `data.id`, which is deprecated. Dedupe on `event.id` first so that a retried delivery doesn't message the user twice.